Sofia runs a small marketing agency and has written an Agent Skill for campaign briefs. She understood how to improve its `description`, but dividing test prompts, running each repeatedly, tallying results and rewriting by hand was taking up her evenings.

The `skill-creator` Skill automates that optimization loop end-to-end. It is available at https://github.com/anthropics/skills/tree/main/skills/skill-creator and does four things:

- Splits the eval set, the labeled prompts that should or shouldn't activate a skill
- Evaluates trigger rates in parallel, a trigger rate being the fraction of runs in which the skill was invoked
- Proposes description improvements using Claude
- Generates a live HTML report

Sofia can watch that report while the loop runs, in place of maintaining her own tally and drafting every revision herself.